Marta, a freelance translator, gets an invitation from a client to look at something the client built in Claude. It arrived at her old university address, while her Claude account uses her personal one. She wonders whether she has to sign up a second time.

She doesn't. The Claude changelog announced on December 10, 2026 that people can accept an artifact invite with their existing Claude account, even if the invite was sent to an email address they don't use with Claude. Marta opens the invite while signed in to her usual account and accepts it there.

Two conditions apply. The artifact's owner, here her client, must be on a Pro, Max, or Ultra plan. Company domain restrictions also still apply to the invite.